The director of a regional theatre tells her communications officer, Leila, to advertise on X so that more people know about the new season and more of them visit the website. Leila has to turn those wishes into numbers she can report. The `x-ads-campaign-plan` skill in the X Ads - Automations.app plugin, available on the Claude marketplace, begins by mapping the business outcome to a measurable result. For awareness, it uses CPM (cost per thousand impressions) together with reach and frequency where those figures are available. For traffic, it uses link clicks and downstream sessions, meaning the site visits that follow. Leila's two goals therefore get different measures in the plan. Like the plugin's other skills, this one is read-only.